Tomás leaves one terminal window open all day just so that his Gmail invoice tagging keeps going, and he would like to have that window back.

The Accounting Email Listener, a Python script in the email-agent demo of the anthropics/claude-agent-sdk-demos repository, can run as a background service. One option is `nohup`, which here sends the output to a file named `listener.log`:

```bash
nohup python accounting_email_listener.py > listener.log 2>&1 &
```

Another option is `screen`, where he starts a session named `email-listener`, runs the script inside it, and then detaches:

```bash
screen -S email-listener
python accounting_email_listener.py
# Press Ctrl+A, then D to detach
```

Either way, the listener in its default continuous mode goes on checking every 5 minutes and applying the 'finance' label to accounting emails.